**Giving a document agent a lookup tool and a summary tool**

An agent in the Claude Cookbook's multi-document agents notebook (LlamaIndex, Python, March 2, 2024) has two tools for its document. The one described as useful for retrieving specific context from that document is named `vector_tool` and runs the vector query engine. The one described as useful for summarization questions about the document is named `summary_tool` and runs the summary query engine. Names and descriptions are set through `ToolMetadata(name=..., description=...)`, and each query engine is paired with its metadata in a `QueryEngineTool` object.